A SessionStart hook in Claude Code runs when a session starts or resumes, and it can return five event-specific fields inside the `hookSpecificOutput` object of its JSON output. `additionalContext` adds context for Claude, `initialUserMessage` supplies the first user message, `sessionTitle` names the session, `watchPaths` lists files to watch, and `reloadSkills` triggers a re-scan of the skill and command directories. These five come in addition to the JSON output fields that every hook can return.

```json
{"hookSpecificOutput": {"hookEventName": "SessionStart", "reloadSkills": true}}
```